While tidying up, an agent run by a graduate student clears out a whole folder, and the folder turns out to be the one holding months of notes on her thesis formatting. She fears the server's copy is about to be erased to match.

She is using the docker-memory demo from anthropics/claude-quickstarts, in which the Python SDK syncs a container directory such as `/mnt/memory/user-preferences` with a memory store, the memory files the server keeps across sessions. Deletes are handled more slowly than edits. A local delete propagates to the server only after the file has stayed gone for 30 seconds and a re-check has been made. The result is that a wiped memory directory re-downloads instead of emptying the store. Deliberately removing a file still works: once the 30 seconds and the re-check have passed, the deletion reaches the server.